Claude Mythos Preview and Claude Opus 4.5 make up the list of deprecated Claude models, meaning models that retire soon. Opus 4.5 has a fixed date, Jan 22, 2027. Mythos Preview, identified only by the full ID `claude-mythos-preview` because it has no alias, has a retirement date still marked TBA. The status holds on the Claude API, Claude Platform on AWS, Microsoft Foundry and Claude Models on Google Cloud (Anthropic managed). Amazon Bedrock and Claude Models on Google Cloud (Google managed) run separate schedules.